**We're about to apply a risky edit to an agent in Terraform. Can our production Claude Managed Agents sessions opt out of it?**

They can, if they name a version. With the Anthropic Terraform provider, each apply that changes an `anthropic_beta_agent` (a type that calls a beta API) publishes a new version of the agent. Which version a session uses depends on how the session refers to the agent:

* **Agent ID only:** the session uses the latest version.
* **Agent ID plus a version:** the session stays on the version it named.

Have your production sessions name the version you trust, which the agent's `version` attribute shows, along with the ID. Sessions meant to try out the edit can give the ID alone.